**Decision guide: does the FMP plugin fit a research task in Claude?**

FMP is a plugin in the Claude marketplace on claude.com that delivers comprehensive financial market data by way of a set of tools. The questions below help match it to a piece of work.

*Is the work financial analysis or investment research?* These are the two uses that FMP's marketplace listing puts forward. The listing also describes the data as trusted and of institutional quality, which is its own assessment.

*Does the task need current figures, past figures, or both?* FMP provides real-time data as well as historical data, so either need falls within what it offers.

*Is the task one that FMP names?* Users of the plugin can:

- look up a company's fundamentals
- pull its financial statements
- screen stocks
- read earnings transcripts
- track trades by insiders and congressional trades

The listing follows these with "and more," so a task missing from the five may still be supported.

*Does a tool name point toward the topic?* FMP has 24 tools. In groups made here for easier scanning, they are:

- Asset types: `commodity`, `crypto`, `etfAndMutualFunds`, `forex`, `indexes`
- Companies and disclosures: `company`, `earningsTranscript`, `ESG`, `form13F`, `Fundraisers`, `insiderTrades`, `secFilings`
- Market activity: `chart`, `commitmentOfTraders`, `marketHours`, `marketPerformance`, `quote`
- Analysis and context: `analyst`, `calendar`, `discountedCashFlow`, `economics`, `news`
- Lookup: `directory`, `search`

When the answers line up with the task, the listing page offers an "Add to Claude" link.